At a ski resort, the database administrator gives the lift-status agent's servers an ordinary login and reserves a second login for changing table structure. Before each release, she plans to add permissions by hand once the new tables exist.

Self-hosted Claude Managed Agents has a setting for this arrangement. The servers need privileges on new tables in order to start, so a deployment with a separate database role for migrations has an extra step at every upgrade: naming the role that the servers use. The setting depends on the platform:

- On Kubernetes, it is `migrate.grantTo` in the server values file.
- On Docker Compose, it is `store.migrate_grant_to` in `compose.config.yaml`.

The value is the servers' role and not the migration role. She makes the edit in the new release's files while the old release is still running, which is the default for this kind of upgrade work.